A customer support widget shows a small caption under each reply naming the model that wrote it. The developer sets the caption as soon as the reply starts streaming from the Claude API and never touches it again. Her requests also allow another model to step in after a refusal, and some captions turn out to be wrong.

The cause lies in how server-side fallback streams. This beta feature (header `server-side-fallback-2026-07-01`) retries a refused request on another model in the same API call, and the second model can take over after text has already arrived. A name recorded at the start may be out of date by the end.

Any app that labels or logs the authoring model has to watch for the handover. It appears as a `content_block_start` event whose block has type `fallback`, and that block's `to.model` field names the model to put in the caption.